On 2026-12-21, TypeScript developers using Anthropic's SDK received two new models, a new stop reason, a new error code and a beta feature, all in version 1.24.0. The error code applies to creating messages and is named `cmek_not_approved`. The stop reason is `schema_enforcement_failed`. The beta feature is thinking titles. The two models are identified as `claude-opus-5-6` and `claude-sonnet-5-6`.